**`task_budget.remaining`: always present, rarely changed**

`task_budget.remaining` follows two rules once your code has compacted the history of a Claude API agent loop. First, it goes on every request from then on, not only the one that carries the newly compacted messages. Second, its value holds still until the client replaces the history again, so it is not decremented request by request. The server counts the tokens in the messages you send on its own. Task budgets are advisory token allowances for an agentic loop and require the beta header `task-budgets-2026-03-13`.